When 95% of tokens repeat across document analysis, most of each request is content that has been sent before. Hebbia's document processing has this shape, since the prompt amounts to only a handful of tokens while the document never changes. For this workload, Hebbia's Claude customer case study puts the possible cut in response times at up to 85%, and the capability it credits is Claude's prompt caching.